**Troubleshooting: mixing up the actors in Claude Platform OAuth**

Several misunderstandings in Claude Platform OAuth (a Beta Service) come from confusing who or what does a job.

**"I can't find where Anthropic issues my app's JWTs."** The identity provider is never Anthropic. It runs in your own infrastructure, signs short-lived JWTs for your back end, and publishes its public keys as a JSON Web Key Set (JWKS).

**"My provider signs JWTs, but how does Anthropic come to accept them?"** Your organization registers the provider through Workload Identity Federation in the Claude Console. That feature exists so that Anthropic accepts JWTs signed with your keys. If the token endpoint returns `invalid_client`, either the client ID is unknown or the JWT that authenticates your app failed a check. Your app's **Client authentication history** in the Claude Console says which check failed.

**"Which account does my back end act as when it bills a customer?"** It authenticates as your app's operator service account. A service account is a non-human account that lives in your Claude organization, meaning your company's organization account with Anthropic.

**"Is the operator service account the same thing as an administrator?"** The two terms are defined differently. "Administrator" refers to a member of a Claude organization with the Admin or Billing role. "Operator service account" refers to the non-human account used by your back end for billing. Someone with the Billing role counts as an administrator without having the Admin role.